**Q: When I open an SSH session from Claude Desktop on my Mac, using Vertex AI, do my plugins' hooks run on the server? And as which user?**

Most of them do, if the host is Mac or Linux. Claude Desktop v7.37095.0 (2026-11-24) changed SSH sessions started from Mac and Linux computers on Bedrock, Vertex AI, Foundry or a gateway, so that most plugins' hooks run on Mac and Linux hosts as the SSH user.

They aren't guaranteed to run, so don't depend on a plugin hook firing in every SSH session. The change also doesn't apply to deployments that use the Enterprise Admin Console, or to those with a Claude apps gateway that serves `code:` settings.